# Worked Example: Sizing an Interview Kit with interview-prep

A hiring manager asks Claude to help plan interviews for an open role, and the interview-prep skill applies. The skill is part of the human-resources plugin in Anthropic's GitHub repository anthropics/knowledge-work-plugins. Its instructions determine how large each part of the result should be.

**Competencies.** The skill tells Claude to define 4-6 key competencies for the role. Suppose the plan takes the four that the skill offers as examples: technical skills, communication, leadership and problem-solving.

**Questions.** Each competency gets its own entries in the question bank: 2-3 behavioral questions ("Tell me about a time..."), 1-2 situational questions ("How would you handle...") and follow-up probes. Multiplying those ranges by the number of competencies gives the totals.

| Competencies in the plan | Behavioral questions | Situational questions |
|---|---|---|
| 4 | 8 to 12 | 4 to 8 |
| 5 | 10 to 15 | 5 to 10 |
| 6 | 12 to 18 | 6 to 12 |

Follow-up probes come in addition to these counts.

**Scoring.** Every competency is rated on a consistent 1-4 scale, and the scorecard carries clear descriptions of what each level looks like. With four competencies, each candidate is rated in four areas on the same scale.

**Deliverable.** Claude's output is meant to be a complete interview kit. For this manager, that means a panel assignment stating who interviews for what, the question bank arranged by competency, the scoring rubric, and a debrief template.